Farida's manufacturing company routes Google token requests through a server of its own, and the key file on each laptop names that server. Since the latest app update, requests fail with `This Google credential was refused`. She wants to keep both the file and the server.

In Claude Desktop on 3P with Google Cloud's Agent Platform (formerly Vertex AI), versions 18.57950.2 and later refuse a credentials file whose `token_url` or `service_account_impersonation_url` is outside Google's own services. When either field names the organization's own host, Farida can add that host to `CLAUDE_CODE_GOOGLE_CREDENTIAL_HOSTS`, in the `env` of the Claude Code managed settings on the device.

That edit needs care. New managed settings can replace Claude Desktop's policy, including the sandbox, so she should follow Anthropic's procedure titled "Add a key to Claude Code managed settings". A credential helper is the other remedy.